An allow domain entry in a Claude Tag bundle lets Claude reach a host, yet it can also take access away. If the Slack channel's environment already allows that host, the entry limits Claude to the entry's own methods and paths. The default methods are `GET`, `HEAD` and `OPTIONS`, so an entry that keeps the defaults stops `POST` requests. The entry is created with `action.type` set to `allow` in the Claude Tag API, which is in beta and available on a Claude Enterprise plan.